Ample Computer is a plugin listed in the Claude marketplace at claude.com/marketplace/plugins/ample-computer. Its listing describes it as website and app hosting that Claude runs for the user. Through the plugin, Claude deploys websites, web apps and APIs, publishes them online with a live URL, and adds databases, file storage and servers to go with them.